**Seeing "rules still hold on these files" when adding a classifier**

The warning "rules still hold on these files" is normal when you add a custom classifier to Claude Approvals by editing an enforced rule, and it won't stop you from merging. Two files travel together in that one pull request: the definition, `def.yml`, and the policy file, `.claude/approvals.yml`. What you do need to check is whether anything was refused. Claude's comment reports that under **Policy files in this change**, and the pull request can be merged when no refusal appears there. Team and Enterprise organizations have Claude Approvals as a public beta.